How fast your organization's token usage on a model may grow is capped on Claude Platform on AWS, and those caps are called ramp limits. As for rate limits, AWS quota systems are the wrong place to look for them, since Anthropic is the party that manages them. An organization that has just been created begins on the usage tier named Start.